**How do cached tokens figure into the price of a Claude eval run? I remember there being one fixed discount for cache reads.**

No single figure holds for all Claude models: the cache-read price differs by model, so look up the rate for the one you're running. The rule is to price every field in the pilot's `usage` data:

- Base input tokens: the model's listed input rate.
- Output tokens: the model's listed output rate.
- Cache writes: 1.25× the input price.
- Cache reads: their own model-specific rate.

Leaving the cache fields out, or charging them as plain input, skews the estimate. Also take the rates from the provider your app uses, since first-party prices don't apply to Bedrock, Vertex or other providers.